Just before leaving the office, Jonas started a cloud check of his pull request, chose to have the results added as a comment, and quit his terminal session. The next morning he resumed the conversation, but the PR still had no comment.

This is how ultrareview, Claude Code's research preview cloud code review, behaves in an interactive session. Claude Code starts the post when the findings arrive, and it keeps the posting choice only in that session. If the session ends before the review finishes, nothing is posted, even when the conversation is resumed later.

```text
/code-review ultra 1234 --post
```

After launching this, Jonas needs to leave the session open until the review is done, typically 5 to 15 minutes. The review runs in the background, so he can keep working there. Posting requires Claude Code v2.1.227 or later and a pull request on `github.com`.